A consultant looks after agent servers for three small clients and is writing an upgrade checklist for each. The bakery runs 0.15.0, the locksmith runs 0.14.0, and the sailing school runs a release earlier than 0.13.0.

With self-hosted Claude Managed Agents, none of them has to install the releases in between on the way to 0.20.0, but the required changes add up with age:

- **Bakery (0.15.0):** the changes for 0.15.0 or earlier, such as the rename from `cma-onprem` to `cma-server`.
- **Locksmith (0.14.0):** those changes plus the ones for 0.14.0 or earlier, such as the required encryption key.
- **Sailing school (before 0.13.0):** both sets, plus `CHANGELOG.md` in the 0.13.0 archive.

All three also make the changes listed for 0.17.0 and 0.16.0. Each release number appears in the name of the installed archive.